**Two odd symptoms, one missing key**

Elena administers Claude Desktop for a robotics firm and has two puzzling reports. A plugin from a marketplace that a user added still loads, though she turned user-added marketplaces off in Claude Desktop's managed configuration. Separately, an engineer's Code tab session shows no sign of the egress allowlist, the list of permitted hosts derived from the firm's `cli` policy in Claude apps gateway.

Both are effects of Claude Code ignoring parent settings, which are the settings Claude Desktop passes when it starts Claude Code. This can happen when an admin source supplies the machine's managed settings and `parentSettingsBehavior: "merge"` is absent. A Code tab session under a `cli` policy then loses the egress allowlist, and plugins already installed from user-added marketplaces can keep loading.

Elena adds `"parentSettingsBehavior": "merge"` beside the gateway login keys in the managed settings source that Claude Code selects on those machines.